A car-sharing startup's worker process wakes when tests finish and builds a fresh request holding only the outcome, on the theory that the API remembers the pending job.

It doesn't. With async tools on the Claude Messages API, where a slow call is answered at once and completed later, the API reads a call's state only from the conversation. The request that delivers the final result keeps all earlier `messages` and declares the same `tools`.

The documented example sends `"model": "claude-opus-5-6"` and `"max_tokens": 16000`, declares `run_tests` and the `wait` tool, and has five alternating messages:

1. `user`: the task.
2. `assistant`: the `run_tests` call.
3. `user`: the running result, a `tool_result` with `status: "running"`.
4. `assistant`: text and the `wait` call.
5. `user`: the result for `wait` and the final test result.

The worker needs the stored history and appends only the fifth message.